`$client->request` is the raw call of the Anthropic PHP SDK, intended for undocumented endpoints. In the example, `method` and `path` are strings, while `query`, `headers` and `body` are PHP associative arrays, and all five are passed as named arguments. Authentication, retries and other client features still apply to the call.

```php
$client = new Client();

$response = $client->request(
    method: 'post',
    path: '/undocumented/endpoint',
    query: ['dog' => 'woof'],
    headers: ['useful-header' => 'interesting-value'],
    body: ['hello' => 'world']
);
```